For organizing teams and members from Claude, the tools run from setup to removal. Setup is covered by `create_team`, `add_team_members` and `assign_project_team`, while `demote_team_managers`, `deactivate_member`, `deactivate_team` and `delete_teams` sit at the other end. These seven tools belong to the Pliant connector, the Claude marketplace listing for the Pliant corporate card and spend management platform.